In the Claude API Go SDK, `NewStreaming` is the method on `client.Messages` that begins a streaming request and returns a stream object. Its first argument is a context. Its second is an `anthropic.MessageNewParams` struct, which carries the `Model`, the `MaxTokens` value and the `Messages` slice. The call below asks `claude-opus-5-6` for a haiku with `MaxTokens` set to 64000.

```go
stream := client.Messages.NewStreaming(context.Background(), anthropic.MessageNewParams{
    Model:     "claude-opus-5-6",
    MaxTokens: 64000,
    Messages: []anthropic.MessageParam{
        anthropic.NewUserMessage(anthropic.NewTextBlock("Write a haiku")),
    },
})
defer stream.Close()
```